**Q: Is the label on a Claude connector purely cosmetic?**

It does more than decorate the name. A connector's label (Verified, Community or Custom) records the level of review the connector received from Anthropic, and it has two practical effects.

First, it influences how the connector is displayed and discovered in the Claude Connectors Directory. Second, it affects some of what the connector can do inside Claude: whether an MCP App's embedded websites and entry points are available depends partly on the label.

One thing the label leaves alone is tool access for Community connectors. After you connect one, its tools have the same capabilities and access as any other connector you grant.